Dmitri is assembling a multi-part video ad for a backpack company from one creator photo. Over the course of the ad the creator should pick up the bag, change pose and shift expression. All of that at once feels like too much for a touch-up, and he is tempted to have the model draw a new picture.

The QuickDesign skill in anthropics/claude-plugins-community addresses that temptation in its avatar reference. When Claude finds itself writing a compose-style prompt, one that requests a fresh frame, because the change feels too big to edit, the reference tells it to ask first whether a fresh frame is really needed. The alternative to consider is breaking the change into smaller edits across the video's segments.

The check matters because, according to the reference, composing with `nano-banana-2` loses the photo's lighting, grain and lo-fi authenticity, while in-place edits keep them.